The `issuer` field in `inferenceGatewayOidc`, `inferenceIdpOidc`, or `inferenceVertexWorkforceOidc` takes a `.us` address when Claude Desktop on 3P signs in to a GCC High or DoD tenant for an LLM gateway, Amazon Bedrock, or Workforce Identity:

```json
"issuer": "https://login.microsoftonline.us/TENANT_ID/v2.0"
```

These tenants use the system browser. Set `inferenceGatewayOidcAuthFlow`, `inferenceIdpAuthFlow`, or `inferenceVertexWorkforceAuthFlow` to `browser`, or leave the key unset, and register the redirect URI `http://127.0.0.1/callback`. A Conditional Access policy that requires a compliant or managed device is satisfied only when the browser is integrated with device identity.